**Questions and answers: showing Claude's streamed output in a web page**

*Do I need to design my own protocol between server and browser?*

No. The Claude TypeScript SDK can relay a stream in its own format. The server creates the stream and hands it on:

```typescript
// Server
const stream = client.messages.stream({
  model: "claude-opus-5-6",
  max_tokens: 64000,
  messages: [{ role: "user", content: "Write a story" }],
});
return new Response(stream.toReadableStream());
```

```typescript
// Browser
import { MessageStream } from "@anthropic-ai/sdk/lib/MessageStream";

const res = await fetch("/api/story");
const stream = MessageStream.fromReadableStream(res.body!);
stream.on("text", (delta) => console.log(delta));
const finalMessage = await stream.finalMessage();
```

*Does the browser need an API key?*

It does not. `MessageStream.fromReadableStream` rebuilds the stream from the response body and provides `.on("text")` and `finalMessage()` without one.

*Which events exist in such a stream?*

The Messages API defines six: `message_start`, `content_block_start`, `content_block_delta`, `content_block_stop`, `message_delta` and `message_stop`. The three `content_block_*` types describe one block of the reply. The start event fires as a text or `tool_use` block begins, a delta fires for each token or chunk, and the stop event fires when the block finishes.

*Will users receive only the visible answer?*

No, and this is the main caution. The relay forwards every event, including thinking and tool calls. If users should not see those, have the server send only the text.

*What does `finalMessage()` add?*

It resolves to the complete message. On the server, the usual pattern is to process events with `for await (const event of stream)` and then `await stream.finalMessage()`, after which `finalMessage.usage.output_tokens` gives the output token count.